Requiring a Google identity token to agree on two points is the recommended setup when a Cloud Run or Compute Engine workload obtains Claude API access through Workload Identity Federation (WIF). One point is the service account's numeric unique ID, which stays stable. The other is its human-readable address, such as `inference-worker@my-project.iam.gserviceaccount.com`. The Anthropic federation rule, which decides which tokens are accepted, holds the ID in `claims.sub` and the address in `claims.email`, and both must match. Request tokens from the metadata server with `format=full` so that the address is present to check.